**Two ways a new plugin version arrives, only one fully blocked**

New versions of a Claude Enterprise plugin can come from uploads through the Plugins API or from an administrator saving in claude.ai. A release process that wants nothing served without its approval is fully protected against the first route: every upload is stored and stays unserved. The second route is only partly covered, because an administrator's saved version may end up as the one members get. The mechanism with this uneven coverage is the pin, shown on the plugin object as `served_version_pinned` being `true`.